**Q: Is matching on `audience` enough for a Claude API federation rule? And if I set several matchers, is it any or all?**

`audience` alone is not sufficient. The `match` object, which holds the conditions the verified JWT must satisfy, needs at least one of `subject_prefix`, `claims` or `condition` when you call the beta endpoint `POST /v1/organizations/federation_rules`. Two shortcuts don't count toward that minimum: a wildcard-only `subject_prefix` such as `*`, and an `iss` entry in `claims` that equals the issuer's own `issuer_url`.

With several matchers it is all: every populated matcher field must pass for the rule to apply. Here is a `claims`-based match:

```json
"match": {
  "claims": {
    "ref": "refs/heads/main",
    "repository_id": "123456789",
    "repository_owner_id": "987654321"
  }
}
```